`sandbox.autoAllowBashIfSandboxed`, the Claude Code setting that runs most sandboxed Bash commands without a permission prompt, also affects ask rules. An ask rule is a permission rule that makes Claude Code prompt you, and a bare `Bash` ask rule names the tool with no command pattern. With the setting on, sandboxed commands can skip that bare rule. This holds outside plan mode and auto mode only.

```json
{ "sandbox": { "enabled": true, "autoAllowBashIfSandboxed": true } }
```